**Pointing Claude at the GitLab project**

The token is made and the GitLab configuration for the company's host is saved under **Organization settings > Git providers**, yet Noor's colleagues at the insurance brokerage still see none of the in-house plugins. She thought saving the configuration was the last step.

That configuration, a public beta feature, only holds the access token. Organization plugin sync on claude.ai also needs the marketplace, the project that lists the plugins, to be added. In **Organization settings**, Noor takes the path that matches her page:

* **Plugins & skills** page: **Add**, then **Sync from GitLab**
* **Plugins** page: **Add plugins**, then **Sync from GitLab**

She enters the project's HTTPS URL, in this form:

```
https://gitlab.example.com/platform/claude-plugins
```

Sync then reads the default branch of that project.